**Design note: what information crosses between executor and advisor**

Our agent will use the Claude API advisor tool, a beta feature enabled by the header `advisor-tool-2026-03-01`. The executor model performs the task and may consult a higher-intelligence advisor model for a plan or course correction. This note records the data flow so that prompts are written with it in mind.

**Inbound to the advisor.** When the executor calls the tool, Anthropic starts a separate server-side inference pass with the advisor model and supplies the executor's transcript as quoted context. That transcript covers our system prompt, our tool definitions, previous turns with their tool results, and the executor's text up to that point in the turn. We will not assume that the executor's thinking blocks are visible to the advisor. A plan that needs the advisor's review belongs in text, since one that appears only in thinking might not arrive.

**Inside the advisor pass.** Our system prompt is material for the advisor to read, while the advisor itself operates under its own Anthropic-supplied system prompt. It has no tools and no context management.

**Outbound to the executor.** The response returns as an `advisor_tool_result` block. The executor gets the advice text alone, without the advisor's thinking, and keeps generating with that advice in hand.

**Retention.** The advisor tool is eligible for zero data retention (ZDR), with restrictions that apply to Covered Models. The advisor model's output is returned in the API response, and nothing is stored server-side once the response is complete.